# How to add a command-provided SSH host to Claude Desktop

Some teams have a tool that creates a development machine and prints its host. The `sshHostCommands` setting connects such a tool to the environment selector in Claude Desktop. Whenever you create the connection, or create another machine for it, Desktop runs the command on your own computer and opens SSH to whichever host the command prints.

**1. Check your app.** You need Claude Desktop v3.6556.0 or later on macOS or Linux, or v4.16336.0 or later on Windows, and you must be signed in with a Claude account. Windows adds two conditions: Desktop has to connect through the OpenSSH client, and the command has to begin with the program's full path.

**2. Add an entry.** The value is an array of objects, and each object needs `id`, `name`, and `command`. In this example, `acme-dev create` is a placeholder for your own tool:

```json
{
  "sshHostCommands": [
    {
      "id": "devbox",
      "name": "Dev box",
      "command": "acme-dev create"
    }
  ]
}
```

Write `command` as a program followed by its arguments. It isn't read as shell syntax, so pipes and variables don't work. The `name` is the label shown in the selector, a single line of at most 200 characters.

**3. Add optional fields.** Point `sshIdentityFile` at a private key such as `~/.ssh/id_ed25519`, or leave it out to rely on your SSH configuration or SSH agent. Use `startDirectory` for the default remote folder; it begins with `/` or `~/`, or is just `~`.

**4. Edit by hand on older versions.** Before Claude Code v2.1.307, the Edit tool refused to add this key to a valid settings file, reporting `Unrecognized field: sshHostCommands`. A text editor gets around that, and Claude Code loads the resulting file. In Desktop, check the Code tab's Claude Code version rather than your terminal's.